Canvas-design, a skill Anthropic publishes in the anthropics/skills repository, marks as critical the goal of "human-crafted quality (not AI-generated)." Claude is told to create work that looks as if it took countless hours, as though someone at the absolute top of their field labored over every detail. The skill also has Claude double-check that nothing overlaps and that the formatting is flawless.